**Q: We're on a Claude Enterprise plan but haven't configured single sign-on yet. I take it the plan alone qualifies us for Claude for Intune?**

The plan alone isn't enough. Anthropic's changelog entry of October 5, 2026 says Claude for Intune, the separate managed Claude app for iPhone and iPad, is available on Enterprise plans with SSO (single sign-on) set up for Claude. You meet the Enterprise condition, but SSO still has to be set up for Claude. SSO also appears in the login itself, since employees sign in to the app with Microsoft and their company's SSO.